The Cowork side panel is the Claude in Chrome side panel running as a Claude Cowork session. Its sessions are saved to the user's history, move with the user across surfaces, and support the user's skills, plugins and connectors. On Enterprise plans it has to be enabled for the organization first; until then, users of the browser extension see the classic side panel.